**Comparison: Claude as a staff tool and Claude inside Doppel's agents**

Doppel, which builds defenses against phishing and other social engineering, uses Claude in two ways, according to Anthropic's case study. Employees work with it directly, and it also runs inside agents and systems that Doppel has built.

| | Staff working with Claude | Agents and systems built on Claude |
|---|---|---|
| Reach | Everyone at Doppel has access, and every team uses it in some way | Some of Doppel's agents are built on the Claude Agent SDK |
| Technical work | Engineers code with agents daily and use Claude for code review and code security | Claude diagnoses missed email detections and proposes changes |
| Models named | Many engineers plan with Claude Fable and execute with Claude Opus | The email repair loop ran on Claude Opus, then moved to Claude Fable |

On the staff side, use extends beyond engineering. Sales turns narratives into technical documents with Claude and red-teams its arguments, testing them for weaknesses, before customers hear them. Marketing looks for keyword and content gaps in SEO data, and Claude answers product support questions in Slack.

On the agent side, threat intelligence reports for customers show the effect. AI agents, including ones built on Claude, handle evidence gathering and synthesis, so a report that needed two to four days of manual work is finished in hours.

The email repair loop is what Doppel calls self-healing: the system learns from real-world threats and proposes its own detection changes. Doppel is building that approach into the rest of its products as it expands its platform to protect both agents and people.